To save time, a platform engineer at a retail chain configured her LLM gateway to allow any request header with an asterisk. Claude for PowerPoint worked until the team switched to sending the gateway token as a bearer token, and then requests stopped getting through.

The Claude Office add-ins (Claude for M365) call the gateway from the browser, which first sends a CORS preflight, an `OPTIONS` request. The gateway's reply must include `Access-Control-Allow-Headers` listing the request headers that the add-in sends, such as:

```
Access-Control-Allow-Headers: x-api-key, authorization, content-type, anthropic-version
```

Under the Fetch specification, the `*` wildcard does not cover the `Authorization` header. Because her manifest now sets `gateway_auth_header: authorization`, she has to name `authorization` in the list explicitly.